The invention-intake skill in the ip-legal plugin of Anthropic's claude-for-legal repository tells Claude to flag detectability before strategic value. Detectability is whether you could tell if a competitor infringed the invention. The skill reasons that an undetectable invention that would be "high strategic value" as a patent is usually of higher strategic value as a trade secret. Claude must not recommend PURSUE, the verdict that warrants a prior-art search and attorney review, on an undetectable invention without addressing the trade-secret alternative.